GleanMark's lookup tools for Claude share the prefix `get_`. The trademark plugin's list includes `get_chain_of_title`, `get_cited_mark_history`, `get_class_relationships` and `get_fame_profile`. Two tools are named for correspondents: `get_correspondent_marks` and `get_correspondent_specialization`. Another two are named for clients: `get_client_portfolios` and `get_client_ttab_activity`, in which "ttab" refers to the Trademark Trial and Appeal Board.